**Q: Code review flagged that our Swift Claude calls set no stop sequences and send no beta headers, unlike our web service. Did the iOS dev forget them?**

The developer didn't miss anything. If the app uses Claude for Foundation Models, the beta Swift package that serves Claude through Apple's Foundation Models framework, those two request-level options aren't available. Stop sequences and beta headers belong to the Messages API, and Apple's provider protocol has no counterpart for either one. The package only surfaces capabilities that the protocol can express, so both are named among its unavailable features. If the reviewer wanted stop sequences to keep output in a predictable shape, look at structured output: annotate a type with `@Generable` and request it with `generating:`, on a model whose capabilities include structured output.